Before renewing a support contract for a veterinary clinic's appointment assistant, a freelance developer has to answer one question from the clinic owner: will the AI behind it stop working this winter? The assistant calls Claude Fable 5 (`claude-fable-5`) on the Claude API, and the owner has seen the word "legacy" attached to it.

The model's lifecycle status settles the question. Claude Fable 5, released on June 9, 2026, is listed as "Active (legacy)". Active means requests to it still work. Legacy signals that it is no longer the current Fable model. Retirement will come no sooner than June 9, 2027, which is an earliest possible date and not a scheduled shutdown.

The developer can tell the owner that the model will not be retired before that date, and can add a move to Claude Fable 5.2, the current Fable model, to the contract's work plan.